A choir's volunteer webmaster zips up the source of the rehearsal-scheduling site and uploads it whenever an agent needs to see it. The agent can't push anything back, and the archive is soon out of date. A `github_repository` resource in Claude Managed Agents clones the repository into the session container before the agent starts, and the agent can read, edit, commit and push with `git`.

In Python, the resource goes to the beta `sessions.create` call:

```python
import os

session = client.beta.sessions.create(
    agent=agent.id,
    environment_id=env_id,
    resources=[{
        "type": "github_repository",
        "url": "https://github.com/owner/repo",
        "authorization_token": os.environ["GITHUB_TOKEN"],
        "checkout": {"type": "branch", "name": "main"},
    }],
)
```

`type`, `url` and `authorization_token` are required. Without `checkout`, the default branch is used, and without `mount_path` the clone lands in `/workspace/<repo-name>`. A fine-grained token with `Contents: Read` allows cloning only; pushing needs `Contents: Read and write`. Mounted repositories stay fixed for the session's lifetime.